**Questions about cost when building on Claude Opus 5**

*What is the main control for token spend and response time?*
The effort parameter, which sets how much the model thinks. Claude Opus 5 defaults to `high`. Where your evals show that quality holds, `low` and `medium` give strong results with far fewer tokens and less latency, and they are meant to be used liberally. Step up to `xhigh` when the coding or agentic work is demanding.

*My app turns screenshots into frontend code. Should I pay for more thinking?*
Consider tools first. For vision work on Claude Opus 5, tool use is more cost-effective than thinking by itself. The model does its best visual work when it can iterate: analyze the image, crop it, and visually verify what it has produced.

*Do I keep the vision workarounds in my old prompts?*
Test them again. Claude Opus 5 is strong at replicating UI and frontend visuals and at reading charts, documents and diagrams, so prompt workarounds tuned for prior models might have lost their purpose.

*Is a team of subagents worth using?*
Subagents are helper agents to which the main model delegates work. Claude Opus 5 manages such teams well. Writer-verifier patterns, in which one agent produces work and another checks it, are effective, and cases of agents overwriting each other are few. When the workload is sensitive to cost, put a cap on delegation.